**Worked example: an evaluation for a PDF Agent Skill**

Suppose you are building an Agent Skill (reusable instructions that Claude loads from a `SKILL.md` file) called `pdf-processing`. One evaluation scenario for it can be written as data, in a JSON object with four fields:

```json
{
  "skills": ["pdf-processing"],
  "query": "Extract all text from this PDF file and save it to output.txt",
  "files": ["test-files/document.pdf"],
  "expected_behavior": [
    "Successfully reads the PDF file using an appropriate PDF processing library or command-line tool",
    "Extracts text content from all pages in the document without missing any pages",
    "Saves the extracted text to a file named output.txt in a clear, readable format"
  ]
}
```

Here `skills` names the Skill under test, `query` holds the request, and `files` lists the input document. The `expected_behavior` array works as a simple testing rubric, describing what a successful run does: read the file, cover every page, and save readable output.

Nothing built in will run this object for you at present. You can create your own evaluation system for it, and the results then serve as your source of truth on whether the Skill is effective.

This object is one of three scenarios you would build. Before writing them, you run Claude on representative PDF tasks without a Skill and document where it fails or lacks context. After writing them, you measure Claude's baseline without the Skill, draft just enough instruction to address those gaps and pass, and then repeat a loop of running the evaluations, comparing with the baseline and refining.